# Rules and classifiers in Claude Approvals

Claude Approvals lets an organization control who has to approve a pull request. The organization writes that decision down as rules in a policy file, `.claude/approvals.yml`. The feature is in public beta for organizations on Team and Enterprise plans.

## What a rule can look at

A rule draws on three kinds of information:

- **Paths** are the files that the pull request changes.
- **Facts** are details of the pull request itself, such as the number of lines changed or the person who opened it.
- **Classifiers** supply the answer to a question about the change.

Paths and facts describe where a change lands and what the pull request looks like. Some questions fall outside both, such as how risky a change is, or whether Code Review passed. A classifier is the tool for whatever paths and facts can't express.

## What a classifier is

Every classifier consists of a name, a question, and the set of answers that it can give. A rule refers to the classifier by name and can depend on the answer that comes back. A team might, for instance, require two people to approve a pull request in general, and require only one person when a classifier rates the change as low risk.

## Where classifiers come from

Anthropic provides two prebuilt classifiers with Claude Approvals:

| Name | What it tells a rule |
| :- | :- |
| `claude/code_review` | Whether Code Review passed |
| `claude/diff` | How much a pull request changed since an approval or an earlier answer |

Using either one takes a single step: write its name in a condition in one of the policy file's rules. A team whose question isn't covered by these two can define a custom classifier in its own repository.